During a release freeze, the platform lead at a ride-scheduling company attaches a guardrail policy that denies `aws-external-anthropic:Delete*`, expecting that nobody can retire any of the company's environments on Claude Platform on AWS. The next morning the staging workspace turns up archived anyway.

Claude Platform on AWS has no hard delete for workspaces; archiving is the only way to retire one. The action for it, `ArchiveWorkspace`, does not begin with `Delete`, so that wildcard never applied. A freeze that blocks every write route under `/v1/organizations/workspaces` has to deny three IAM actions by name:

```text
aws-external-anthropic:CreateWorkspace
aws-external-anthropic:UpdateWorkspace
aws-external-anthropic:ArchiveWorkspace
```

With those three denied, the affected principals can no longer create, modify or archive workspaces.